Sending messages or changing important files has real consequences, so users should stay near and review what Claude does; they can stop or redirect it while it works. To approve each action first, they choose Manual, the default on Enterprise plans outside the Cowork side panel in Chrome. To let Claude proceed without step-by-step questions, with automated safety checks ahead of most actions, they choose Auto, which is rolling out as the default for Pro, Max, Ultra, and Team. Both are options of the message box's permission setting in the new Claude experience, switchable anytime and applied conversation-wide.